At a property management company, a Claude agent summarizes tenant calls into shared notes. The developer notices that whole bank account numbers keep landing in those notes, when staff only need enough digits to tell two accounts apart.

Anthropic's "Payments, account numbers, and financial records" system prompt block opens with three sentences aimed at this problem:

```text
Do not copy full account numbers, full card numbers or full government ID numbers into files, messages or notes unless the task needs them in full. Check who will read the result before you include any of these. Use the last four digits where a reference is enough.
```

These lines ask Claude to keep complete numbers out of its output unless the job requires them, to consider the audience first, and to shorten a number to its final four digits when it only serves as a pointer. They apply to any agent handling customer records.